**Q: I pressed Stop in the Claude for M365 pane, but Excel is still grinding away and won't respond. Isn't Stop supposed to cancel the operation?**

Stop ends Claude's wait, not the step that Office already started. Claude for M365 hands each step to Office and waits for it to finish, so once a recalculation or large read is underway, Office keeps running it. A timeout works the same way: Claude reports that the wait limit was reached, but Office is still running the step. After a timeout, wait until Office responds, save the file, and then ask Claude for a smaller step.